The MCP Antitrust Policy restricts talk about suppliers and customers in Model Context Protocol Project Meetings (project-related or sponsored meetings, conference calls and other forums). Participants must not, in fact or appearance, discuss matters about actual or potential individual suppliers that might exclude them from any market or influence how firms conduct business toward them. Matters about actual or potential customers are prohibited when they might influence the business conduct of firms toward those customers.